**Q: I'm a financial advisor, not a banker, so most of Anthropic's financial-services repo looks aimed at someone else. Is there anything built around my day-to-day?**

There is. The claude-for-financial-advisors plugin in the anthropics/financial-services repository covers advisor workflows. It handles meeting prep and follow-up, compliance pre-check, prospect intake, rebalance review, and alts (alternative investments) and estate briefs.

The plugin works on live data from the advisor's own systems: the CRM, portfolio, planning and estate platforms. It is listed among the vertical plugins of Claude for Financial Services, which are bundles you add for the workflows you need. The repository's general warning applies: nothing in it is investment, legal, tax or accounting advice, and you remain responsible for verifying outputs and for compliance with the laws and regulations that apply to your firm.